A Claude Code cloud session started from the terminal gets its code by cloning. The cloud VM clones your current directory's GitHub remote at your current branch, and it doesn't copy your local checkout. Uncommitted changes and unpushed commits therefore stay behind unless you push first. There is one exception: if the repository has no git remote, or the Claude GitHub App isn't installed on it, Claude Code uploads your local repository instead.